**I plan to charge teams back using analytics cost data. Some of them run on our Priority Tier commitment. Any traps?**

Several. The Usage and Cost Analytics API (beta) shows requests served under a Priority Tier commitment on `GET /v1/organizations/analytics/usage` with `service_tier: "priority"`. On `GET /v1/organizations/analytics/cost`, those same requests add zero token cost to both `amount` and `list_amount`, because the commitment covers them. A team with heavy priority traffic can look nearly free.

The commitment fee won't appear either: it is billed separately and isn't part of this data, so you have to allocate it yourself. Web search on those requests is still billed at the standard rate. Requests beyond the committed capacity are served and priced at the standard tier.